**Q: First step for `supplier-quote-request`: how does Claude locate the plant's setup?**

This skill in the Claude for Manufacturing plugin tells Claude to find the plant setup first by running a shared script. The command is run from the task's own folder, and the instruction is never to `cd` into the plugin:

```
python3 -I <this skill's folder>/../../shared/scripts/plant_setup.py find
```

Claude is then told to do the script's `setup_page_first` step. After that, it reads the profile at `profile_path` and any rate at `rates_path`, following the plugin's `../../shared/replies.md` file.